`files.json` is the index in a ZIP archive of an Artifact version's files, as returned by the Compliance API's Download Code Artifact Content endpoint. The archive has one top-level folder, named for the Artifact, which holds `files.json` and, under `files/`, the files that the archive includes. If it includes no file, there is no `files/` folder. The index is written last, so treat the archive as incomplete if it cannot be opened or its top-level folder has no `files.json`.